# When Auto Mode Gets No Verdict from the Server

Auto mode in Claude Code relies on a classifier to decide whether an action can run without your approval. With server-side classifier review, that judgment comes from the server. Sometimes nothing usable comes back, and Claude Code denies the action with a message containing `gave no verdict`. If Claude Code can work out the kind of failure, it adds a category in parentheses:

```text
The server-side auto mode classifier gave no verdict (timed out), so auto mode cannot determine the safety of <tool>.
```

The text that follows this sentence is addressed to Claude and says whether one retry can help. Ahead of some of these denials, Claude Code inserts a wait, which keeps Claude's next attempt from following immediately. A person in an interactive session sees the wait in the spinner, which reads `Auto mode check unavailable` and counts down. Pressing `Esc` at that point interrupts the turn.

A run of responses without a verdict can lead auto mode to end the turn:

```text
Auto mode is unavailable — the server returned no safety verdict for the last 10 responses, so Claude stopped. Send a message to try again, or switch out of auto mode.
```

This stop is recoverable. Your next message makes Claude try again, and the tally of responses begins afresh.

Older releases behaved differently. Before v2.1.280, Claude Code denied every action from a verdict-less response straight away, and it never stopped the turn for this reason.